When a Claude Enterprise organization has one custom retention period for chats and another for projects, an order of precedence decides between them: the period for projects overrides the period for any chats. Primary Owners and Owners, the roles able to set these periods, should account for this rule when configuring custom data retention controls, since data past its retention period is permanently deleted.